`BetaToolRunner` is the Anthropic Go SDK's support for tool use, and it is in beta. Tool use means letting Claude call tools as part of answering a request. Alongside it, the Go SDK covers the Claude API itself, such as sending message requests. One Anthropic product is missing for this language: the Agent SDK is not yet available for Go.